# Learning journal: my first evening with the Anthropic Python SDK

**19:10.** I'm on a MacBook and have a fresh Claude API key starting with `sk-ant-`. I put it in the environment:

```bash
export ANTHROPIC_API_KEY="sk-ant-..."
```

Note to self: this lasts for this shell session only, so I'll stay in this window.

**19:20.** Made a folder with an isolated environment and installed the SDK.

```bash
mkdir claude-quickstart && cd claude-quickstart
python3 -m venv .venv && source .venv/bin/activate
pip install anthropic
```

**19:35.** Wrote `quickstart.py`. No key appears in the file, because the SDK reads `ANTHROPIC_API_KEY` by itself.

```python
import anthropic

client = anthropic.Anthropic()

message = client.messages.create(
    model="claude-opus-5-6",
    max_tokens=1000,
    messages=[{"role": "user", "content": "How do sourdough starters work?"}],
)

for block in message.content:
    if block.type == "text":
        print(block.text)
```

**19:50.** I wondered why a loop is needed, so I decided to look at the raw JSON with `ant`, the Claude Platform CLI. Installed it with `brew install anthropics/tap/ant`. The alternative on macOS is `curl -fsSL https://platform.claude.com/install/ant.sh | sh`, which I could reuse on my Linux box or in WSL. The CLI reads the same environment variable as the SDK.

**20:05.** The loop makes sense now. A Messages API reply is an object with `type: "message"` and `role: "assistant"`, and `content` is an array of blocks. Claude's words are in the `text` field of a block marked `"type": "text"`. cURL and `ant messages create` both give back these same fields.